**Three ways to mask data during co-browsed form help**

Sensitive inputs can be kept from a remote support agent in three ways: hidden entirely, shown only in part, or hidden according to the form step the customer has reached. These are full masking, partial masking and contextual masking, in that order, and the first is the recommended choice. All three appear as privacy protection patterns for the Zoom Cobrowse SDK in the Form Completion Assistant use case of the partner-built Zoom plugin, which is kept in Anthropic's knowledge-work-plugins GitHub repository.